**Getting five matches for an embedded question**

To retrieve five product descriptions for a user's question, the Claude Cookbook's February 18, 2024 Python recipe on retrieval-augmented generation with Pinecone hands the question's Voyage AI embedding to the index. What it passes as the search vector is the `.embeddings` attribute of the Voyage result `question_embed`, rather than the result object itself. The count of five comes from `top_k=5`. The call that performs the search is `index.query`, made on the connected Pinecone index.

```python
index = pc.Index(index_name)  # pc is the Pinecone client
question_embed = vo.embed([USER_QUESTION], model="voyage-2", input_type="query")  # vo is the Voyage client
results = index.query(vector=question_embed.embeddings, top_k=5, include_metadata=True)
```